A game developer on Windows copies an install line from a teammate's chat message. The teammate works on a Mac, so the line is the macOS and Linux command for Claude Code:

```bash
curl -fsSL https://claude.ai/install.sh | bash
```

PowerShell rejects it. Two errors mark this situation: `'bash' is not recognized as the name of a cmdlet` and `A parameter cannot be found that matches parameter name 'fsSL'`. For either one, the fix is to use the Windows installer command for Claude Code.

A second pair of errors also comes from a mismatch between a command and the shell, the program that interprets what is typed. If the developer next sees `irm is not recognized` or `The token '&&' is not a valid statement separator`, he should switch to the Claude Code install command that is right for the shell he has open.